Before shipping a zero-output call that fills the Claude API prompt cache, a developer can run through five questions. Is the call part of a Message Batches request? Does it force tool use with a `tool_choice` of `{"type":"any"}` or `{"type":"tool"}`? Does it set `output_config.format`? Does it turn on extended thinking through `thinking.type: "enabled"`? Does it stream with `stream: true`? A yes to any of these, alongside `max_tokens: 0`, gets the request refused with `invalid_request_error`.